A complete written proof that fewer than two verify queries have certified cannot end a run at once, even in later rounds of `/math-proof:siege` from the math-proof plugin. One audit wave goes out first, and the conclusion follows. Apart from that case, a judge at round MIN_ROUNDS or later is free to conclude once the goal is fully established. The ledger entry does not wait for the audits: "PROVED: [GOAL] …" or "REFUTED: [GOAL] …" is written in the same step as the verify queries, with no mark between status and tag, since [AUDIT] lines record certification.